**How Resumable Messages treats an incomplete `thinking` block**

Resumable Messages, once turned on in the Claude API, withholds any `thinking` block that Claude hasn't finished. Three things follow for such a block: it is absent from the response's `content`, it carries no signature, and an application can't send it back in a later request. The Resumable Messages token is the only thing that continues the unfinished thinking.